Automatic token injection in Claude Managed Agents (beta) depends on a URL match: if the agent connects during a session to an MCP server whose address equals a stored `mcp_server_url`, such as `https://mcp.linear.app/mcp`, the token is added for it. Credentials keyed that way are MCP credentials, typed `mcp_oauth`, `static_bearer` or `wag`. Vaults, the per-user credential collections, accept one other category as well, environment variables, typed `environment_variable`.